**`page` and `next_page` in List Telemetry Destination Workspaces**

`page` is the optional string query parameter that paginates the Claude API's beta List Telemetry Destination Workspaces endpoint, which reads a telemetry destination's workspace list. Its value is an opaque cursor copied from the `next_page` field of a previous response. A request without `page` gets the first page. On the last page, `next_page` is null. Here `$NEXT_PAGE` holds the cursor from the prior response:

```bash
curl "https://api.anthropic.com/v1/organizations/telemetry_destinations/$DESTINATION_ID/workspaces?page=$NEXT_PAGE" \
    -H 'anthropic-version: 2026-10-21' \
    -H "Authorization: Bearer $ANTHROPIC_API_KEY"
```